Ten tools, split one, six and three, make up the tool list of a media and social intelligence server on the Claude marketplace. The three share the prefix `unified_retrieval_`, the six share the prefix `listening_`, and the single one is `explore_plus_list_searches`. This set belongs to the Meltwater MCP server, whose users need an active Meltwater subscription.